**Briefing: the BlueConic plugin for Claude**

BlueConic appears as a plugin in the Claude marketplace, at claude.com/marketplace/plugins/blueconic. Its listing describes the purpose in one line: "Connect Claude to your BlueConic CDP and explore tenant data through dynamically generated MCP tools." CDP stands for customer data platform. MCP is the Model Context Protocol, through which a client application such as Claude gains tools that it can call.

The phrase "dynamically generated" matches the way the software starts up. According to the listing, BlueConic MCP runs locally. When it starts, it loads the OpenAPI specification belonging to the user's tenant, which is the user's own BlueConic environment. An OpenAPI specification is a machine-readable description of an API's endpoints.

What reaches Claude as MCP tools is a specific part of BlueConic's API: the read-only GET endpoints. Those tools retrieve tenant data, which fits the plugin's stated purpose of exploring it.

Claude is one of several clients that can use this software. The listing states that the same codebase also works with Cursor and VS Code, along with other stdio-based MCP clients, meaning clients that communicate with an MCP server over standard input and output.

The marketplace page carries an "Add to Claude" link, which opens in a new tab.